**Sessions that outlast the app window**

Suppose you want to hand Claude Code a task and then quit the Claude desktop app while the work goes on. A session running in the cloud does that: closing the app does not end it. To get this behavior, open the Code tab, click the environment selector beneath the prompt box, and choose **Cloud** instead of a Local entry.